**Q: Suspected compromise, MCP tunnel containers already stopped. Anything to change on the Claude side, like in my API calls?**

Yes, two things, in this order. For MCP tunnels on Claude Platform (research preview), first detach the upstream MCP servers, meaning the servers that sit behind the tunnel. Remove them from every Managed Agent session that uses them, and stop sending their URLs in the `mcp_servers` block of your Messages API requests.

Then archive the tunnel, either from the **MCP tunnels** list in the Claude Console or through the API. Archiving is the step that invalidates the tunnel token, and it also detaches the tunnel's domain.